**How customers are warned before a linked app reaches its limit**

Members with the Admin or Billing role hear from Anthropic twice as a linked app uses up its monthly dollar allowance. One message comes at 80 percent of the amount, and a second comes when the full amount is reached. Neither is sent if the customer set the amount to $0 USD. These messages track the app's spend cap, the per-app monthly limit in Linked billing, which is in beta for the Claude API.